**Q: Fixed a typo in `mail.host` and saved the file. Am I done, or is there another step? Self-hosted Claude Managed Agents on Docker Compose.**

One step remains: restart the server, the same way you do when setting up email. That holds after fixing any settings error, whether it concerned mail, `console.url`, or a section written twice in the settings file.

Two cautions apply. Search the server log before you restart, with `docker compose logs migrate cma-server`. And if you run `docker compose up`, do it only in a terminal with no `ANTHROPIC_`, `CMA_`, `SSL_CERT_`, or proxy variables set, using the same `COMPOSE_FILE` value or `-f` options that started the stack.